cubic, an AI-powered code review platform that selected Claude Sonnet 4, leaves AI-generated comments on the code that it reviews. Anthropic's customer case study on cubic reported that 98% of those comments received positive developer feedback. The case study lists this number among its key results, next to figures for review time and shipping speed.